While designing the database for a recruiting tool, a developer plans columns for what comes back once an agency agrees to pay for its Claude usage. One draft column is the name of the agency's Claude organization.

That column can't be filled from the code exchange. In Linked billing (Claude Platform OAuth, beta), the response from `https://auth.claude.com/v1/oauth/token` doesn't identify the organization that the customer linked. It holds these values:

- `connection_id` is the ID of the connection. Keep it on the customer's record so that your back end can end the connection later.
- `access_token` is the customer's own token.
- `refresh_token` gets new access tokens, and appears only if the requested scope included `offline_access`.

The schema therefore needs a connection ID on the agency record and secret storage for one or two tokens.